Terrain maps from a drone surveying company's agent are spread over many inactive sessions, and the administrator wants a short script that renews all of them and prints proof for each one.

On a self-hosted Claude Managed Agents server, an update session request with no changes resets a session's idle time, which matters because a session past its idle limit can lose its `/workspace` files. This Python SDK loop, run as an administrator from a terminal that points at the server, lists the agent's idle sessions and updates each with only its ID:

```python
client = Anthropic()

for session in client.beta.sessions.list(
    agent_id="agent_local_011CYm1BLqPXpQRk5khsSXrs", statuses=["idle"]
):
    print(session.id, client.beta.sessions.update(session.id).updated_at)
```

Each printed line shows a session ID and its `updated_at` value. Replace the agent ID with your own. For a paused agent, run the script once the agent is `paused` and just before the unpause.